An engineer at an online fitness studio is writing a support ticket about a browser class that broke mid-session, and he needs some way for Zoom staff to trace that exact session. The identifier he wants is the Web Tracking ID, which the Zoom plugin's "SDK Logs & Troubleshooting" reference (in Anthropic's knowledge-work-plugins repository) calls essential for Zoom support to investigate Web SDK issues. It is the value of the `x-zm-trackingid` response header.

He opens the browser DevTools and selects the Network tab. With Meeting SDK Web, he looks for the request starting with `info?meetingNumber...`; with Video SDK Web, the request starts with `lsdk?topic...`. Clicking that request shows its Response Headers, where he copies the header's value into the ticket. The reference's example looks like this:

```
x-zm-trackingid: v=2.0;clid=us04;rid=WEB_abc123xyz...
```